One domain entry in her organization's settings looks wrong, and Nadia, a backend developer at a publishing firm, wants her Go admin tool to fetch that entry, correct it or drop it entirely.

The beta `Domains` resource for Claude Tag bundles in the Anthropic Go SDK has a method for each of those steps. On `client.Beta.Organization.ClaudeTag.Bundles.Domains`, `Get` sends GET, `Update` sends POST and `Delete` sends DELETE, all to `/v1/organizations/claude_tag/bundles/{bundle_id}/domains/{domain_id}`. Each takes a context, a `domainID` string and its own params struct. Fetching or updating returns `*anthropic.BetaClaudeTagBundleDomain`. Deleting returns a different type, `*anthropic.BetaClaudeTagDeletedBundleDomain`.

```go
var update anthropic.BetaOrganizationClaudeTagBundleDomainUpdateParams
domain, err := client.Beta.Organization.ClaudeTag.Bundles.Domains.Update(ctx, domainID, update)

var del anthropic.BetaOrganizationClaudeTagBundleDomainDeleteParams
deleted, err := client.Beta.Organization.ClaudeTag.Bundles.Domains.Delete(ctx, domainID, del)
```

Nadia supplies her SDK client as `client` and fills in the params for whichever call she makes.